The Kiteworks MCP Server, listed as a plugin in the Claude marketplace, includes a key feature called Folder Operations. With it, an AI assistant connected to a Kiteworks instance over the Model Context Protocol (MCP) can navigate folder hierarchies. The assistant can also change the folder structure in four ways, by creating, renaming, moving, and deleting folders.